**Q: Our Google Cloud project already has a few workload identity pools that other teams own. I'm connecting Claude Tag through a VPC Service Controls perimeter, and I'd rather not expose their pools along with mine. Is there a way around that?**

Yes: give Claude's workload identity pool its own Google Cloud project. The ingress rule for Claude Tag's token exchange (`sts.googleapis.com`) must allow any identity, because Google requires it, and it applies to the pool's project, so every pool in that project becomes reachable by anyone sending a token. With Claude's pool alone in a separate project, the other teams' pools stay outside the rule. The pool's project doesn't have to own the resources Claude uses.